Keeping the number of helper agents low on Claude Opus 5 can be done with four rules in the prompt. First, hand off only big jobs that are genuinely independent and can run in parallel; a wide multi-file investigation qualifies. Second, anything that takes a handful of tool calls stays with the main agent. Third, helpers are not for verifying or double-checking the model's own output. Fourth, one helper is preferred over several whenever one can finish the job. These rules make up a subagent delegation instruction, useful in any harness that supports subagents.